**Q: I assumed that clicking Remove under Import history would wipe everything the import put on my laptop. Is that the case?**

No, some data remains. In Claude Desktop for Claude for Government, removing an import (under **Settings > Import & export > Import history**) deletes the imported conversations and projects, including chats you've continued since, and that can't be reversed. The files belonging to imported projects are left on the computer, by default in `Claude/Projects` inside your home folder, until you delete them yourself. If the import came from a zip file exported from Claude Desktop on another computer, its other data, such as memory and skills, also stays after the removal.